**Q: After my team adds their old Claude Science app projects to Claude, where is that data stored, and whose retention rules apply?**

Whatever members add from the standalone Claude Science app is stored in your organization's Claude account. Anything they don't add stays where it is. Retention for the added copies depends on the plan:

* **Team:** copies added to Claude are kept under Anthropic's standard data retention practices.
* **Enterprise:** added projects, and the chats inside them, follow your organization's data retention settings for projects.

Enterprise admins shouldn't assume that the project retention settings cover everything. Other items, such as artifacts, skills, and memories, may follow different rules.